**Q: What kinds of files can come out of a Zoom cloud recording?**

Six file types appear in the reference table of the Recording & Transcription guide, part of the partner-built Zoom plugin for Claude (anthropics/knowledge-work-plugins):

| File type | Extension |
|---|---|
| MP4 | .mp4 |
| M4A | .m4a |
| CHAT | .txt |
| TRANSCRIPT | .json |
| VTT | .vtt |
| TIMELINE | .json |

MP4 holds the video and M4A holds audio only. CHAT contains the chat messages, TRANSCRIPT is a transcript with timestamps, VTT is a WebVTT captions file, and TIMELINE records meeting timeline events. TRANSCRIPT and TIMELINE both use the .json extension, so the extension alone does not distinguish those two. The guide's download examples pick files by checking `file.file_type`.